**Do batched requests need a different format from normal messages?**

I have a pile of prompts to send to Claude as one batch from Node.js, and this is my first time. Must I rewrite my requests?

**Answer:** You only wrap them. The Anthropic TypeScript SDK handles batch processing under `client.messages.batches`. Its `create()` method takes a `requests` array, and every item has two fields: `custom_id`, an identifier for that request, and `params`, which is identical to a standard Messages API request.

```typescript
const client = new Anthropic();

const batch = await client.messages.batches.create({
  requests: [
    {
      custom_id: "my-first-request",
      params: {
        model: "claude-opus-5-6",
        max_tokens: 1024,
        messages: [{ role: "user", content: "Hello, world" }]
      }
    }
  ]
});
```

Add one object per request, then use `batch.id` to fetch the results once processing ends.